An admin who wants to keep a particular service out of reach, even when a member has linked it as a personal claude.ai connector, can restrict it at the organization level. That restriction still applies when Claude Tag, Anthropic's Claude app for Slack channels, works with a member's personal connectors in a channel, so the block covers all members. The control lives on the **Connectors** admin page, found at claude.ai/admin-settings/connectors.